A publisher's tool drafts full equipment manuals with Claude Opus 4.6. The developer has been asking for one short chapter per call and stitching the pieces together, on the assumption that a long document can't come from a single request.

Claude Opus 4.6 is an older Opus, but it allows up to 128K output tokens. The condition is that large outputs require streaming, where the response is delivered piece by piece as it is generated. To get a long manual in one go, the tool has to make a streaming request.

The input side has room as well. Claude Opus 4.6 has a 1M context window, so the specifications and style guide can travel together in the prompt. The model supports adaptive thinking, which is the recommended thinking mode for it.